A maintenance manager has every machine running this morning, but she has to decide which ones deserve her crew's attention next quarter. She isn't chasing a single failure. Her question is "which machines are hurting us most?"

The breakdown-diagnosis skill in Anthropic's Claude for Manufacturing plugin, kept in the GitHub repository anthropics/claude-plugins-official, answers this with its batch mode, Step 9 of the workflow. Batch mode runs across all assets instead of one incident and produces a "bad actor ranking." Machines are ranked on two measures: total downtime minutes and failure frequency.

The skill treats this as a different question from "what is wrong with this machine right now," and gives that as the reason it is a mode within the skill rather than a separate report. For Step 9, Claude is told to read `reference/bad-actor-mode.md`, which covers the batch ranking and its coverage traps.